Step 2 of the alts-brief skill, part of Anthropic's Claude for Financial Advisors plugin, gathers the liquid side of a household's finances from the firm's portfolio platform, which may be Orion Connect, Addepar or Envestnet. It pulls total liquid or investable assets, the current cash balance, the target allocation to alternatives as a percentage (from the investment policy statement, or IPS, or from a model), and household assets under management (AUM). These figures let the brief size alternative investments in the context of the whole household.